A review of an agent loop turns up a function that rewrites older messages before each Claude API request. That finding matters for more than the prompt cache, which such an edit can restart. The API also checks some edits to history under a feature called preserved thinking. Any application containing history-editing code like this should be considered for a preserved-thinking migration, starting with the Preserved Thinking documentation's account of the edits that are checked.